A dynamic workflow in Claude Code, a script that a runtime executes to orchestrate many subagents, is resumable in the same session after an interruption. Subagents and skills behave differently, because interrupting either one restarts the turn. With agent teams, where a lead agent supervises peer sessions, the teammates keep running. Workflows can be used on all paid plans (after turning them on in `/config` on Pro), with Anthropic API access, and on Amazon Bedrock, Google Cloud's Agent Platform and Microsoft Foundry.